# What destroying a resource means in Claude Tag's Terraform provider resources

Terraform manages systems from configuration files, and destroying a resource has consequences in the system behind it. For Claude Tag, which configures Claude in Slack, the `anthropic_beta_claude_tag_*` resources of Anthropic's provider call a beta API that only Claude Enterprise organizations can use. Two resource types deserve care.

**The channel.** Destroying an `anthropic_beta_claude_tag_slack_channel` resource removes the channel from Claude Tag. Its settings, sessions, memory, and other Claude Tag data are deleted irreversibly. The outcome is identical for a channel that someone set up outside Terraform. Destruction therefore suits one purpose only, which is real removal. An administrator who merely wants Claude off keeps the resource and sets `enabled = false`.

**The Bundle attachment.** An `anthropic_beta_claude_tag_bundle_target` resource attaches a Claude Tag Bundle. Destroying the resource detaches the Bundle.

A `removed` block is the way to end management without these effects. It is written in place of the resource block. Its `from` argument holds the resource address, and its `lifecycle` block sets `destroy = false`. A channel with one Bundle attachment needs two such blocks, because the channel's block says nothing about the attachment:

```hcl
removed {
  from = anthropic_beta_claude_tag_slack_channel.incidents

  lifecycle {
    destroy = false
  }
}

removed {
  from = anthropic_beta_claude_tag_bundle_target.incidents

  lifecycle {
    destroy = false
  }
}
```

Each further attachment resource gets a block of its own. The change takes effect when `terraform apply` next runs, after which the channel remains in Claude Tag with its Bundle attached and Terraform no longer manages either resource.